The **Context** tab of a Claude Code project is where threads deliver write-ups as files when the work isn't code. For a folder of contracts or a support-ticket export that you return to with new questions, upload the documents instead of adding a repository. A request such as "find the ten most common integration mistakes in these tickets" comes back as a file there. Projects is in public beta on Pro, Max, Ultra, Team, and Enterprise plans.